Every week someone asks Hana, who handles billing support, the same short question. She wants a page that answers it at a glance.

The FAQ template in the `/kb-article` skill of the customer-support plugin, in Anthropic's knowledge-work-plugins repository, gives a quick answer to a common question:

```
# [Question — in the customer's words]

[Direct answer — 1-3 sentences]

## Details
[Additional context, nuance, or explanation if needed]

## Related Questions
- [Link to related FAQ]
- [Link to related FAQ]
```

The title is the question as a customer would phrase it, and a direct answer of 1-3 sentences follows. The skill says to answer in the first sentence and to group related FAQs and link between them. It also draws a line on length: if Hana's answer needs a walkthrough, the article is a how-to, not an FAQ.